Editing earlier turns of a Claude API conversation can trigger a check on some models, and that check can fail. The mechanism is the prefix check, part of preserved thinking on Claude Platform. Code that rewrites conversation history should establish which edits are checked and on which models, then handle both possible outcomes, since the result of a failure varies by model.